A Hermoso affiliate program, which pays approved affiliates commission on sales, does not have to stop paying after a customer's first payment. The Claude marketplace listing for the Hermoso Creators & Affiliates plugin states that commission can keep paying on a customer's later payments, and it gives the upper limit as 60 months.